**Heading to Claude Sonnet 5. What did auditing change there?**

*Short version, please: we're leaving Claude Sonnet 4.6, and I need to tell my lead what a prompt cleanup is likely to buy.*

In the one Sonnet migration Anthropic measured, the benefit was cost. On its support-desk evaluation of the move from Claude Sonnet 4.6 to Claude Sonnet 5, auditing the prompts brought the cost per ticket down, and accuracy stayed where it was.

A prompt audit looks for text and settings written for a different model than the one you now run. Claude Code does it with a single command, `/claude-api prompt-audit`, which proposes its edits as a diff for you to review.